**Verbosity instructions for Claude Sonnet 5**

A verbosity instruction is text added to a prompt to make Claude Sonnet 5 write less. One example reads:

```text
Provide concise, focused responses. Skip non-essential context, and keep examples minimal.
```

Further instructions can target a specific pattern, such as over-explaining. For these, positive examples that demonstrate the right level of concision tend to be more effective than negative examples or statements telling the model what not to do.